# Worked example: a missing language server in a mixed-language repository

Priya uses Claude Code in a terminal on a repository with Java, Kotlin, Go, Rust and Python code. She wants Claude to get diagnostics for all five, so she installs five code intelligence plugins, each of which connects Claude Code to one language's server: `jdtls-lsp`, `kotlin-lsp`, `gopls-lsp`, `rust-analyzer-lsp` and `pyright-lsp`.

Three of the binaries are already on her machine. She has `jdtls` from Eclipse JDT.LS for Java, `kotlin-lsp` from JetBrains' Homebrew tap for Kotlin, and `pyright-langserver` from the `pyright` package for Python. She forgot the other two.

When Claude makes faulty edits to a Go file and a Rust file, no diagnostics line follows either one. Priya runs `/plugin`, opens the **Errors** tab and finds two rows that name the binaries to install:

```
Executable not found in $PATH: "rust-analyzer"
Executable not found in $PATH: "gopls"
```

She adds `rust-analyzer`, which is a rustup component. On her machine it lands in a directory that is already on the `PATH` of the shell where she started `claude`. Claude Code tries again at Claude's next edit to a Rust file, and the server starts within the same session.

Go goes differently. She installs `gopls` with `go install`, and it ends up in a directory absent from that shell's `PATH`. Further edits in the running session don't help. She opens a shell whose `PATH` includes the directory, confirms with `which gopls`, and starts a new `claude` session from there.